**How an authorization server can tell the person chose their Claude account**

When Claude connects to an MCP connector, it sends the developer's authorization server a request for access to the person's account. With Claude as a sign-in option (beta), that request can differ in one respect depending on the person's choice in Claude's sign-in dialog box. If they picked **Continue with Claude**, it carries one additional parameter:

```
idp_hint=claude
```